**No padding in `/law-student:flashcards`**

The flashcards skill in the law-student plugin of Anthropic's claude-for-legal repository tells Claude not to invent cards to hit a count target. If the outline, notes or casebook excerpt that the student supplies yields only 8 confident cards, the student gets 8. `[VERIFY]` is the skill's tag for a card stating a rule that needs confirmation, and the skill holds that padding a deck with `[VERIFY]`-heavy guesses is worse than delivering a smaller deck.